**How AirOps reached the enterprise quality bar**

Hitting the enterprise quality bar for agents in content marketing depended, by AirOps' own account, on iterating fast enough. AirOps made this claim for its Code w/ Claude 2026 talk about building AirOps Next, which named clearing that bar as one of two problems harder than execution. The company attributed the necessary iteration speed to Claude Managed Agents and the Claude Agent SDK.